**Surely `git@` style remotes work for mounting a repo in Claude Managed Agents? Git accepts them everywhere else.**

They don't work here. The `url` field of a `github_repository` resource, which mounts a repository into the session sandbox, accepts one form in the Managed Agents beta: the HTTPS address `https://github.com/<owner>/<repo>`. Any other form is rejected with an `invalid_request_error`. That rules out SSH URLs, and it also rules out an HTTPS address that ends in `.git`, so `https://github.com/org/repo.git` needs its suffix removed. A valid Python entry is:

```python
{
    "type": "github_repository",
    "url": "https://github.com/org/repo",
}
```

Credentials have their own field on the same resource, `authorization_token`, which holds the GitHub token used for cloning and pushing.